**Making the first request in a thread run fast**

You can have Claude's first piece of work in a Slack channel thread run in fast mode, Claude Tag's quicker and more expensive output setting. Before making the request, send `@Claude !fast` in that thread, even though Claude isn't part of it yet. This starts the thread's session in fast mode and applies the same switch to an Opus model that an existing session would get. Direct messages are stricter: there, `!fast` needs a thread in which Claude is already at work.